The ClickUp plugin for Claude includes time tracking among the capabilities in its marketplace description on claude.com. Two of its 13 listed tools serve that purpose: `getTimeEntries` and `createTimeEntry`. As the names indicate, the first gets time entries and the second creates a time entry. Users of the plugin track time through natural language commands.